**Q: I'm on Canva Pro. I heard canva-creator makes me confirm the template and go through every image slot before generating. Is that accurate?**

Yes, on both counts. The canva-creator skill in Anthropic's small-business plugin never auto-selects a template for Canva Pro or Teams users; it always confirms the choice with the owner.

It also never skips the slot-by-slot asset inventory, a table with one row per slot per design showing which photo or text fills it. The reason is practical: multi-slot templates render placeholder landscapes when any slot is empty. If a template has more image slots than your brief has photos, the skill pauses and asks how to fill them.